The owner of a bakery chain asked a contractor to improve the order-taking chatbot that runs on the Claude API, with one condition stated up front: the paragraph that sets the brand's voice stays exactly as written. In round six the contractor notices that trimming that paragraph would lift the eval score.

The contractor is doing eval hill-climbing, the loop behind `/claude-api hillclimb`: run a fixed eval, read the failures, change the app, run again. When the scope is set before the loop starts, the owner says what may be changed and what is off-limits. A change that raises the score by editing off-limits content is not an improvement, and neither is a change that breaks any other constraint the owner stated. The trimmed paragraph therefore cannot be counted as a win, whatever the number says, and the contractor has to look for gains in the parts that are in scope.